**Merging three levels into one channel read**

Because a Slack channel's Claude settings may be defined on the channel, on its workspace or in the Slack defaults set in claude.ai, an auditor wants the combined result. One flag on the channel read of the Claude Tag API (beta, Claude Enterprise organizations only) requests it. A Go or C# program sets `IncludeInherited`, a PHP or Java program sets `includeInherited`, and Python code passes `include_inherited=True`.